A developer at a ski-rental booking site swaps the URL in a hand-written HTTP client from `/v1/organizations/cost_report` to `/v1/organizations/analytics/cost` and is about to ship with the headers untouched.

One header has to be added first. The old path belongs to the legacy Usage and Cost API, along with `/v1/organizations/usage_report/messages`, and neither needs a beta header. The Usage and Cost Analytics API, their migration target, is in beta and requires one on every request:

```bash
curl --globoff "https://api.anthropic.com/v1/organizations/analytics/cost?\
starting_at=2026-09-01T00:00:00Z&\
ending_at=2026-09-08T00:00:00Z" \
  -H "anthropic-version: 2026-10-21" \
  -H "anthropic-beta: analytics-usage-cost-2026-08-24" \
  -H "x-api-key: $ANTHROPIC_API_KEY"
```

The SDK and the `ant` CLI send both headers automatically, so only raw HTTP clients add it by hand. The two legacy endpoints aren't available to Claude Enterprise organizations, whereas the Analytics endpoints serve Claude Console and Claude Enterprise organizations alike.